**Identifying a Zoom Phone app and exchanging OAuth tokens**

To call Zoom's Phone APIs, an app needs an OAuth identity, and it needs a secret for the OAuth token exchange. Zoom Marketplace shows both under App Credentials for the General OAuth app. According to the Zoom Phone reference in the Zoom plugin for Claude (partner-built, in anthropics/knowledge-work-plugins), the identity goes into the `.env` file as `ZOOM_CLIENT_ID` and the secret as `ZOOM_CLIENT_SECRET`. The reference lists each of the two as required.

```
# app identity for Phone APIs
ZOOM_CLIENT_ID=
# token exchange
ZOOM_CLIENT_SECRET=
```